"We moved the project to a newer engine release last week, and now the meeting feature misbehaves. Is it our code?" Tomasz, who maintains a training simulator in Unreal, asks this before opening a single source file.

Versions are worth checking here. The troubleshooting guide "Unreal Common Issues," part of the partner-built Zoom plugin in Anthropic's knowledge-work-plugins repository, lists version mismatch issues as one of its problem areas for the Zoom Meeting SDK on Unreal.

The guide asks for two confirmations. First, the Unreal engine version must be compatible with the package. Second, the wrapper package version and the docs should come from the same release family. The wrapper is the C++ and Blueprint layer through which Unreal projects use the SDK. Tomasz notes his engine version, checks it against the package, and then verifies that the documentation he reads matches his wrapper's release family.